**A colleague told me the BlackRock Advisor Center connector can run made-up what-if scenarios as well as past market events. Is that true?**

Your colleague is right. The BlackRock Advisor Center listing in the Claude marketplace says that the connector can stress test a portfolio against historical or hypothetical scenarios. It also shows which positions drive the outcome, so the advisor sees the holdings behind the result. Two suggested prompts cover stress testing. The first is "Stress test this portfolio against a 20% market drop". The second covers both a recession and rising rates: "How would this portfolio hold up in a recession or if rates rise?"